Five sessions show flags in the console, yet the morning email listed only two. The on-call developer for a smart-home app's troubleshooting agents, hosted on self-hosted Claude Managed Agents, suspects that mail delivery is dropping items.

The explanation lies in the two levels that risk detection assigns. A **High risk** session is flagged and, provided email is set up, included in the message that follows a daily check. It also counts toward automatic pause, the option that stops an agent without manual action, but only when the session was created within the last 24 hours. A **Medium risk** session gets a flag and triggers no email.

Here the three absent sessions are Medium risk, so the email was complete. To keep track of Medium risk sessions, the developer has to look at the flagged sessions directly rather than rely on the inbox.